Marcus starts Claude Code with `claude --effort low` for a quick cleanup, yet the session still reasons heavily. Months ago he added a variable to his shell profile and forgot about it.

Claude Code decides a session's effort level, the setting for how much Claude reasons, by taking the first of these that applies:

1. The `CLAUDE_CODE_EFFORT_LEVEL` environment variable
2. A level picked in the session, such as with `/effort`, the `/model` picker or `applyFlagSettings()`
3. Launching with `--effort`
4. Your settings: the level saved for the model, or an `effortLevel` key
5. The model's default effort

The variable in Marcus's profile is `CLAUDE_CODE_EFFORT_LEVEL`, which outranks both his flag and anything he picks with `/effort`. Removing it from his environment lets `--effort low` take effect.